**Q: I assumed the `scroll` action in the Claude beta browser toolset accepts an element reference like "ref_7" and an amount in pixels. Is that how it works?**

No on both counts. In the Claude beta Messages API, the browser toolset's `scroll` action scrolls at a viewport position, and its `target` must be a coordinate target. The optional `scroll_amount` counts scroll-wheel notches, from 1 to 10, and defaults to 3. `scroll_direction` is one of `"up"`, `"down"`, `"left"` or `"right"`, and `tab_id` is optional. Bringing a referenced element into view is the job of a separate action, `scroll_to`. This `scroll` input moves five notches down:

```json
{
  "scroll_direction": "down",
  "target": { "type": "coordinate", "x": 400, "y": 300 },
  "scroll_amount": 5
}
```